**Q: We use the Anthropic API and I have a privacy question that goes beyond model training. Where do I look, and how do I find out who to contact?**

Start with two Anthropic resources: the Trust Center and the Commercial Terms. Anthropic points commercial customers to them for more information about using an Anthropic commercial offering, such as the Anthropic API, Claude for Work or Claude Gov. They are also where to look if you want to know how to contact Anthropic about a privacy-related topic.

On training itself, Anthropic by default does not use inputs or outputs from commercial products to train its models. It may do so if you explicitly report feedback or bugs or otherwise choose to allow it to use your data.